Tasks and Code sessions from a previous Claude Desktop install don't have to be located by hand when bringing them into Claude Desktop on third-party (3P). The import wizard searches the computer, shows a list of the sessions it detects, and lets the user decide how far into the past the import should reach. This happens in the wizard's second step, labeled **Claude & Code**, which is usable unless the managed configuration sets `allowedOrganizationUuids`.